**Q: Which fields are on a Claude Tag Bundle Target?**

A Bundle Target, the object that the beta Claude Tag API's Attach Bundle endpoint returns for one Bundle attached to one Slack channel or workspace, has four fields. `type` is `"slack_channel"` or `"slack_workspace"`, `id` identifies the Bundle Target, and `created_at` is the date-time the Bundle was attached. The fourth field depends on the type: a channel target has `slack_channel_id`, which starts with `slch_` and is the channel object's `id` rather than Slack's `channel_id`, and a workspace target has `slack_workspace_id`, which starts with `slws_`. A channel target has this shape, with placeholder values:

```json
{
  "id": "id",
  "created_at": "2019-12-27T18:11:19.117Z",
  "slack_channel_id": "slack_channel_id",
  "type": "slack_channel"
}
```